**Keeping per-call approval for sends through an update**

Prompts for sending mail, changing events or posting in Teams can disappear after a device moves to Claude Desktop 18.57950.1 or later, with no new configuration change. The cause is an existing `allow` for one of the local Microsoft 365 connector's send tools, which becomes active at the update. Administrators who want users to go on approving every call should replace that value in `toolPolicy` with `ask` ahead of the rollout.

```json
{
  "toolPolicy": {
    "outlook_send_mail": "ask",
    "outlook_send_draft": "ask"
  }
}
```